# How to build a compliance matrix with the grant-rfp-writer skill

The grant-rfp-writer skill, part of Anthropic's Small Business plugin in the GitHub repository anthropics/knowledge-work-plugins, has a drafting reference that opens with "Mechanics first, prose second." A technically excellent response that misses a required form scores zero, so the compliance matrix, the checklist a submission is validated against, is built before any writing.

**Step 1. Extract from the solicitation** (the funder's or agency's request):

- every required section, in the order named
- page limits, per section and overall
- format constraints: font, size, margins, line spacing, file type, file size
- every required form, certification and attachment
- evaluation criteria with their point values
- question deadline, submission deadline with time zone, and submission method

**Step 2. Map each requirement to the part of the response that answers it.**

```
Req    Source        Requirement                     Answered in    Status
L-3.1  Sec L p.14    Technical approach, ≤10 pages   Vol I §2       Draft
L-3.2  Sec L p.14    Past performance, 3 refs        Vol I §3       Draft
L-4    Sec L p.16    SF-33 signed                    Vol III        Not started
M-2    Sec M p.19    Key personnel resumes           Vol I §4       Missing 1
```

**Step 3. Give every row a status.** The reference warns that a requirement without a row is the one that gets missed, and that evaluators are usually required to reject rather than allowed to overlook.

**Step 4. Use the point values to budget effort.** The skill reads the solicitation's evaluation section as a published scoring rubric and treats it as instruction. The reference says small organizations routinely write what interests them most instead of what carries the most points, then lose by a margin that reallocating the effort would have covered.